# How a Claude Managed Agents session starts

In Claude Managed Agents, a session is a stateful interaction with an agent that was created beforehand. It references that agent and an environment, the template for the container where tools run. The optional `initial_events` array on the create request decides whether work begins right away.

When the field is left out, the platform registers the session with status `idle` and does no work. The sandbox is provisioned later, at the point the session first needs it. Sending `initial_events` as an empty list has the same effect as omitting it.

A list with at least one event starts the agent loop within the create call. This Python SDK request creates the session and delivers its first message together:

```python
session = client.beta.sessions.create(
    agent=AGENT_ID,
    environment_id=ENVIRONMENT_ID,
    initial_events=[
        {"type": "user.message", "content": [{"type": "text", "text": "Review the auth module."}]},
    ],
)
```

A session created this way has `running` as its first status and does not pass through `idle` on the way there. A client that treats an `idle -> running` change as its signal that work has begun will wait forever. The `status` field on the create response is the place to look.

Seeded events are handled like any others. Before the create response returns, the platform validates each one, stores it in the order of the list, and gives it a server-assigned ID. The result is the same as posting those events to the send-events endpoint immediately after creation, and that endpoint's rules for the content of each event apply unchanged.